The tool runner's job in Anthropic's Claude SDKs changes with the API underneath it. Used with the Messages API, it handles the agentic loop: it runs tools when Claude calls them, handles the request/response cycle and manages conversation state. Used with Managed Agents, it takes the form of a session tool runner in the Python, TypeScript and Go SDKs, and its role narrows to running tools for the session's custom tool calls, because the session runs the agent loop. Both uses are in beta.